# The Twin: how Pressmaster models a person's thinking

Pressmaster, a startup that produces thought leadership content with Claude, did not begin with personalization. Its first product was a static questionnaire whose answers were turned into copy, and the results were generic. When growing numbers of users asked for help creating first-person content, the team concluded that it needed a system that would get sharper as it learned more about a person. It pivoted to building a personalized model of how each user thinks about their domain.

That model is called the Twin. It is a knowledge model of one user, and it accumulates over time from four kinds of input: interviews, voice recordings, uploaded materials, and every interaction with the platform. According to Anthropic's case study of the company, Claude reasons across the Twin so that drafts reflect the user's particular angle on the facts as well as the facts themselves.

A second component, which CEO and co-founder Raoul Plickat calls the "ideation ecosystem," addresses what to write about. It is a background layer, also driven by Claude, that brings together audience intelligence, real-time trends and the user's accumulated knowledge. Each interaction with the platform triggers an agent, which reasons across those signals and proposes ideas in line with where that person would naturally take the conversation.

Plickat, whose team was running Claude Sonnet 4.6 and Claude Opus 4.6 at the time of the case study, explained the choice of models this way: "We primarily use Claude for content creation because it consistently produces outputs that feel closer to human reasoning and expression." He added: "The depth, structure, and nuance make it particularly well-suited for thought leadership and long-form material."